**Why is `marketplace.name` empty for our plugin in Claude Code telemetry?**

*Set `OTEL_LOG_TOOL_DETAILS=1`. Plugin name now shows on the cost metric, marketplace still doesn't. What am I missing?*

You aren't missing a setting. On Claude Code's OpenTelemetry cost counter, `claude_code.cost.usage`, the `marketplace.name` attribute records the marketplace from which the owning plugin was installed, meaning the plugin reported in `plugin.name`. Claude Code emits it solely for official-marketplace plugins. For a plugin from anywhere else the attribute is absent, and `OTEL_LOG_TOOL_DETAILS=1` doesn't change that. The variable reveals real names in `agent.name`, `skill.name`, `plugin.name`, `mcp_server.name`, and `mcp_tool.name`, which is why your plugin's name appeared. Use `plugin.name` to attribute cost for plugins outside the official marketplace.